**The anatomy of the m5-onboard toolchain**

The m5-onboard skill, shipped in the cwc-makers plugin, divides the provisioning of an M5Stack ESP32 device among seven Python scripts and two reference documents. The main orchestrator is `onboard.py`. Port discovery and chip identification belong to `detect.py`, and `fetch_firmware.py` queries the M5Burner API and downloads the firmware. `flash.py` wraps esptool, the utility that writes the image. `smoke_test.py` checks the I2C bus, LCD, speaker and buttons. Shared serial and REPL helpers for paste mode, hard reset and boot-log capture live in `mpy_repl.py`.

The seventh script, `install_apps.py`, has three duties. It pushes a directory of `.py` files into `/flash/` through the paste-mode REPL, in which a block of code is sent whole before it executes. It backs up `boot.py` as `boot_uiflow.py` before overwriting it. And when the bundle includes a root `main.py`, it writes the `boot_option` NVS key.

Of the references, `hardware_signatures.md` maps chip and I2C fingerprints to a model and its firmware, and `uiflow2_nvs.md` lists NVS keys with their types and failure modes.

Two libraries support the scripts. Any script that imports `serial` calls `vendor_path.ensure_on_syspath()` before its first third-party import, which puts `scripts/vendor/` at the front of `sys.path`. That directory holds pyserial pinned at 3.5 under BSD-3-Clause, roughly 500 KB of pure Python, so port enumeration and REPL I/O work on a fresh clone without pip. esptool is handled differently: it is GPLv2+, so it stays outside the tree to keep the repository cleanly Apache-2.0. It is listed in `requirements.txt`, detected with `importlib.util.find_spec("esptool")`, and launched as `[sys.executable, "-m", "esptool", ...]`.